**Q: Last I checked, skills in MCP were still just a proposal under debate. Is SEP-2640 still open?**

That picture is out of date. SEP-2640, the Skills Extension proposal for the Model Context Protocol (MCP), has Final status and was merged on September 13, 2026. The Skills Over MCP Working Group counts it among its completed milestones. The result is the official Skills extension, identified as `io.modelcontextprotocol/skills`, which the group maintains in the GitHub repository modelcontextprotocol/ext-skills. The debate you remember may be the discussion on SEP-2076, "Agent Skills as a First-Class MCP Primitive", from which the group emerged. With SEP-2640 Final, the group's work focuses on implementation support, interoperability and evolution of the published extension.